Marcus, a QA engineer, is writing tests for a Rust assistant that books meeting rooms through tools. He needs to know which bad replies should be flagged when a tool has promised data in a particular shape.

In the Rust Model Context Protocol (MCP) client tutorial, that promise is the tool's `outputSchema`, and the method `validate_tool_output` reports two failures. `validator` is the tool's compiled `jsonschema::Validator`, and `result` is an `rmcp` `CallToolResult`:

```rust
let Some(structured) = &result.structured_content else {
    bail!("Tool {name} declares an output schema but returned no structured content");
};
if let Err(error) = validator.validate(structured) {
    bail!("Structured content from tool {name} does not match its output schema: {error}");
}
Ok(())
```

The first test case is a tool with a schema that returns no `structured_content` at all. The second is structured content that fails the schema. Neither check runs for tools without a schema or for results with `is_error` set, which return `Ok(())` earlier.